An HVAC contractor has sent two emails to a property manager who has never heard of him, and neither got an answer. He is tempted to skip ahead and simply ask again for a meeting.

The outreach-composer skill in Anthropic's Small Business plugin would have him send something different. In its four-message cold outreach sequence, message 3 goes out on day +11, stays within 80 words and asks for nothing. According to the skill, it is the message most owners skip and the one that most often works.

Its content should be something the prospect can use whether or not they ever buy: a relevant code change, a seasonal warning or a benchmark. The contractor might send a seasonal warning. The skill explains that this message gets read precisely because it is the only one in the sequence that isn't asking for something.